**Members lost our plugin after a bad scan. What's the quickest way to restore it?**

*Our team's plugin vanished for everyone this morning because the new version got withheld by its content scan. The fix will take a day. Can the Claude Plugins API get people working again now?*

Yes, provided the plugin is organization-owned and in a `manual` marketplace. Change the served version, which is the version members receive. Set `served_version_id` to an earlier version whose scan does not withhold the plugin, and members get it back. Next, store your fixed version and wait until its scan reads `pass` or `warn`. Then set `served_version_id` to the fixed version. That last step is required, because the rollback pins the plugin permanently and the fix is served only when someone chooses it.